# Design note: starting, opening and deleting local Code sessions

This note describes how Claude Desktop v18.19841.1 (2026-12-01) changed local Code sessions, the sessions that run Claude Code on the user's own computer.

## Starting without a worktree

A new local session can use a worktree, which has its own folder apart from the project folder. Setting up that folder can fail. Previously the session stopped. After the release, a session that the user starts usually began in the project folder, and a notice reported the switch. The consequence matters: Claude then edits the user's files directly, on whichever branch the folder currently has. The Worktree location can be changed in Settings.

## Opening other sessions in split view

Split view places sessions side by side. Claude in a local session had been limited to opening sessions that it started itself. The release extended this to the user's other Code sessions. In Manual, Accept edits and Plan modes, Claude asks before opening one. Opening a session is more than a display action, because it can start the session and continue its work, just as when the user opens it.

## Deleting a session

Deletion began reaching beyond the app. After a local session is deleted, its conversation may not be resumable in a terminal. That warning includes a conversation that the user continued in the terminal, and one that was brought into the app by resuming or importing it. A user who still plans to resume a conversation from a terminal should keep the session. The Delete action also gained the ability to offer deletion of the session's closed side chats.